Why did Terraform stop at the first error when a second attempt might have worked? The developer of a podcast-transcription tool asked this after a laptop lost Wi-Fi on a train while `terraform apply` was creating Claude Platform resources.

The Anthropic Terraform provider (`anthropics/anthropic`) behaves this way on purpose. After a dropped connection or a server error, it doesn't retry most creates, because a repeated request could produce a duplicate. The error therefore doesn't prove that nothing was made: the object might exist while being absent from Terraform state, Terraform's record of what it manages. An interrupted apply can leave the same gap.

Before applying again, the developer checks for the object and imports it if it is there. Left unimported, it can cause the next apply to fail or to create a duplicate.